**First running result: replacing it after an empty response**

A first running result is the initial `tool_result` with `status: "running"` that makes a tool call async on the Claude Messages API. If Claude answers it with an empty response, which you leave out of `messages`, and the job then finishes, replace that block with the final result alone. Keep the identifier of the work, such as the job ID, in the new text. For job 12, the last message becomes:

```json
{
  "role": "user",
  "content": [
    { "type": "tool_result", "tool_use_id": "toolu_01", "content": "Job 12: 227 passed, 1 failed: test_login" }
  ]
}
```